Impact in humanitarian work is actually made by local and hyper-local actors, according to Nayid Orozco, and that is the reason given for treating their performance as the larger goal for AI. Orozco observed that much of the sector concentrates instead on how its own organizations use the technology. The view that raising local performance is "the bigger prize" belongs to Prosper Global, where Orozco is responsible for the Claude deployment.